A freelance developer is quoting a job for a real estate agency that wants listing follow-ups sent from Zoom's email product, plus a small add-in for agents writing messages. Before naming a price, she wants to know where the project could hit a wall.

The partner-built Zoom plugin for Claude, kept in the anthropics/knowledge-work-plugins repository, has a Zoom Mail reference (`zmail-sdk.md`) inside its `zoom-apps-sdk` skill. That reference lists four limitations of Zoom Mail integration. The account requirement is Zoom Workplace Pro+ with Zoom Mail. The email format requirement says messages must be RFC 2822 compliant and base64 encoded. The plugin context restriction says Zoom Apps SDK mail features work only in the Mail tab. The editor requirement says HTML must comply with Tiptap specifications. Her quote can check the agency's plan first, then cover message encoding, the tab restriction and editor markup.